**`ANTHROPIC_AUTH_TOKEN` and its precedence**

`ANTHROPIC_AUTH_TOKEN` is an environment variable that holds an access token for the Claude API, for example for a cURL request that creates a Claude Managed Agents session (beta). When it is set, it takes precedence over your Workload Identity Federation settings. For that reason, define it only in the shell where you run the cURL request that reads it.